**The `tool_used: Skill` grader after trimming descriptions**

A `tool_used: Skill` grader in a Claude Code plugin's eval suite is the way to check that skills still trigger after their descriptions have been shortened. The check matters because Claude matches a request against a skill's description. Cutting that text lowers the plugin's always-on cost (the tokens added to every session where the plugin is enabled), but it can also stop the skill from triggering.